It is tempting to trim a continue request on a Claude API message thread (beta) down to the new messages and a response `id`. The thread does keep `system` and `tools`, so those must go. Settings like the model, the `thinking` configuration and `output_config` work the opposite way: they are repeated on every turn exactly as the create request sent them. These repeated settings are the fixed fields. Hand-built requests must include them each time, while the SDK thread helper sends them again for you.